Rehearsing a negotiation, a job interview or a difficult conversation out loud is a task for Claude's voice mode, where you speak and Claude replies aloud. Ask Claude to take the opposite role and to press you with unexpected follow-up questions. Language learners can use the same spoken exchange to listen to pronunciation and then attempt it themselves in a live conversation, keeping in mind that voice mode's support for languages other than English is in beta.